# Troubleshooting: a Claude Desktop 3P configuration stopped loading after the August 2026 update

**Applies to:** third-party (3P) deployments of Claude Desktop that fetch settings from a bootstrap server, the server whose address is set in `bootstrapUrl`.

**Symptom.** After devices moved to v1.32352.0 (2026-08-17), the managed configuration failed to load.

**Check the URLs first.** That release carried a breaking change: managed-config URL settings began rejecting any value with embedded credentials, in the form `https://user:password@host…`. A configuration that relied on this keeps failing until the credentials are taken out.

**Fix.** Remove `user:password@` from `bootstrapUrl` and send the service-account credential as headers. The two keys for this arrived in v1.32885.1 (2026-08-18), so devices need at least that version:

- `bootstrapHeaders` holds static headers that go out with every bootstrap fetch.
- `bootstrapHeadersHelper` is the absolute path of an executable that prints headers as JSON, which suits a rotating token. Its output is merged over the static headers.

Deliver both through device management or a local configuration file, the only places they are accepted from. Header values are masked in diagnostics.

**Will users have to sign in for the fetch?** As released in v1.32885.1, no per-user sign-in was required for it when either key was set and no `bootstrapOidc` provider was configured, because the headers counted as sufficient authentication. If a per-user sign-in bearer was present too, it still won on `Authorization`.

**A milder failure.** One bad connection value in a served configuration behaved differently from v1.32352.0 on. The app reported that field by name and kept the organization's other settings in force. A model entry for a non-Anthropic model was skipped with a warning instead of invalidating the whole configuration.